Certificate authority (CA) changes on a Claude Enterprise MCP tunnel produce no email from Anthropic. A tunnel's CAs are the certificates that Anthropic uses to verify the server certificate of the organization's proxy, so a newly added CA changes which proxies Anthropic trusts. Because no message arrives in anyone's inbox when that happens, the organization has to monitor the tunnel itself and look for any CA that its own staff didn't add.